About 5 minutes is the point at which the agent's bash tool stops any single command, according to the Clinical Trial Forecast skill's simulation brief in anthropics/life-sciences. For that reason the simulation is launched in the background using bg.py. A second limit applies to the whole job: `python3 simulate.py --n-sims {{n_sims}} --seed 1 --out results.json`, with `{{n_sims}}` replaced by the simulation count, has to finish end to end in under 60 minutes. Anything longer gets divided into pieces, each with its own output file. Both conditions govern how `simulate.py` is run.